**When a marketplace's `headersHelper` command is blocked**

On Claude Code v2.1.238 or later, a plugin marketplace's `headersHelper` command does not run if the organization's managed settings have `allowManagedHooksOnly` set to `true`. A marketplace declared by the managed settings themselves is spared, so its `headersHelper` command still works. For any other marketplace, the command is allowed only with the explicit setting `"disableCommandPluginSources": false`; omitting that key leaves the block in force.